New to her team, Mei has been asked to tag a stored agent secret from her laptop. The team works through Google Cloud, her `gcloud` tool is set up, and she is about to request an Anthropic API key for the job.

The curl request for Update a Credential on Google Cloud (Anthropic managed) authenticates with a Google access token rather than an Anthropic API key. The token comes from application default credentials, and the shell fetches it inside the header:

```bash
-H "Authorization: Bearer $(gcloud auth application-default print-access-token)"
```

The header has the same Bearer form as the Claude API version, which sends `$ANTHROPIC_API_KEY`; only the value changes. Mei adds it to her POST to the `claude.googleapis.com` URL that ends in `/invoke/v1/vaults/$VAULT_ID/credentials/$CREDENTIAL_ID`. That call edits a credential in a vault and is in beta, so it also carries `anthropic-beta: managed-agents-2026-04-01`.